# `output_config.effort`

`output_config.effort` is an optional Claude API setting that states how much effort the model should put into its response. It has five valid values: `low`, `medium`, `high`, `xhigh` and `max`. Higher levels may result in more thorough analysis, but they take longer. The field sits inside the `output_config` object, which the beta `POST /v1/messages/count_tokens` endpoint accepts in its body.

```json
{"output_config": {"effort": "high"}}
```